**Porting a script to the Claude Tag API and my key isn't being accepted (401). Did I put it in the wrong place?**

Possibly. The Claude Tag API, a beta for Claude Enterprise organizations, expects an Enterprise Admin API key in the `x-api-key` header, alongside the beta header:

```text
x-api-key: <your Enterprise Admin API key>
anthropic-beta: experimental-claude-tag-2026-10-21
```

A `401` has two causes: the request carried no `x-api-key` header, or the API doesn't recognize the key in it. Check that your script actually sends the header and that the value is your Enterprise Admin API key. A key of the wrong kind or one lacking the needed scope shows up as a `403` with an error code.